The Sumble plugin for Claude includes three job tools and three people tools. Its job tools are `FindJobs`, `GetJobDescription` and `FindRelatedPeopleToJob`. Its people tools are `FindPeople`, `EnrichPerson` and `FindRelatedPeopleToPerson`. Sumble's listing in the Claude marketplace says that users can track hiring signals from job postings, find decision-makers by job function and seniority, and enrich contacts with email addresses.